**Additional methods of the MCP Apps `App` class**

The `App` class from the TypeScript package `@modelcontextprotocol/ext-apps` handles communication between an MCP App's UI and its host, the Model Context Protocol application that renders it. Its members include `connect()`, which establishes communication, `ontoolresult`, which receives pushed tool results, and `callServerTool()`, which calls server tools. The class also has further methods in three areas: logging, opening URLs, and updating the model's context with structured data from the app.